**In-process teammates that are no longer running**

An in-process teammate in a Claude Code agent team can be brought back after it has stopped running. When Claude messages it, Claude Code restores the teammate in the same session, gives it any conversation saved for it, and uses the message as its next prompt. Exiting and resuming a session is a separate case, and agent teams have known limitations around session resumption. The feature, in which a lead session coordinates other Claude Code instances, is experimental and needs `CLAUDE_CODE_EXPERIMENTAL_AGENT_TEAMS=1`.